**Questions and answers: what do Enterprise Admin API read scopes return?**

The permissions on an Enterprise Admin API key are called scopes. These answers compare four read scopes that are easy to mix up when building reports for Claude Enterprise.

*Which scope shows how widely Claude is being adopted?*
Use `read:analytics`. It reads engagement, adoption, cost and usage reports through the Claude Enterprise Analytics API.

*Do token usage reports need another scope?*
They do not. `read:analytics` also reads token usage and cost reports through the Usage and Cost Analytics API.

*Which scope reads the chats and files themselves?*
That is `read:compliance_user_data`, a Compliance API scope that works only while the Compliance API is on. Besides chats and files, it reads projects, artifacts, session transcripts, organization users, group members and user preferences, the last of which is in beta.

*Can a key see the tags on a private project?*
Yes. `read:project_tags` acts on projects across the organization, private ones included. It returns the organization's tags, each tag's list of values and the tags set on every project. The Admin API for project tags is in beta.

*What if the report finds untagged projects?*
Fixing them takes `write:project_tags`, which sets or removes the tags on each project and adds values to a tag's list. It has the same organization-wide reach, covering private projects too.

*How does a report include Claude Academy data?*
Give the key `read:academy`. Claude Academy enrollments become readable with that scope, members' email addresses among the data.